# Review comments on a plan for two new MCP groups

A contributor drafted this plan for launching a working group and an interest group in the Model Context Protocol (MCP) project and asked for a review.

```
1. Submit the working group charter, then look for sponsorship.
2. Proposers vote on the first member list.
3. Interest group: skip the charter, it's only for discussion.
4. Later charter edits: the Lead approves them.
```

**Line 1: reverse the order.** A proposed MCP working group needs sponsorship first, and so do its Leads, the people who run it. Ask in whichever Discord channel is nearest your topic, or use `#wg-ig-group-creation`. The proposers submit the charter only once the group is sponsored.

**Line 2: wrong decision-maker.** Approval of a new working group's initial member list rests with the WG Lead.

**Line 3: an interest group has a charter too.** After sponsorship, its Facilitators (the interest group's leaders) organize the group and submit a charter the same way a working group would. Place that file under `docs/community/interest-groups/`.

**Line 4: a Lead proposes but does not approve.** For either kind of group, a charter change can come from a Lead, a Facilitator or a Core Maintainer. Core Maintainers approve it, and it gets an entry in the charter's Changelog.

A corrected plan reads:

```
1. Get sponsorship for the working group and Leads, then submit the charter.
2. WG Lead approves the initial member list.
3. Interest group: once sponsored, Facilitators submit a charter
   under docs/community/interest-groups/.
4. Charter changes: proposed, approved by Core Maintainers,
   recorded in the Changelog.
```